**"State the measurable target" in Claude Code prompts**

"State the measurable target" is a Claude Code prompt library pattern for tasks whose goal is performance or coverage. The prompt supplies both the metric and the threshold, which leaves no ambiguity about when the task is complete. An example:

```text
get the bundle size under 200KB and show me what you removed
```

Bundle size is the metric and 200KB is the threshold. Swap in your own metric and number before sending a prompt like this to Claude Code.